A technical writer already has a Claude Code prompt hook that asks a model whether the changelog was updated. It can't open the file, so she wants a version that reads the repository, and she hopes to reuse her existing configuration.

She can convert it to an agent hook, an experimental hook type that spawns a subagent with tool access. She sets `type` to `"agent"` and puts `$ARGUMENTS` in the prompt text as the placeholder for the hook input JSON:

```json
{
  "type": "agent",
  "prompt": "Verify that the changelog describes the latest changes. $ARGUMENTS"
}
```

The fields match those of prompt hooks, with two differences. Agent hooks have their own default timeout, so she should set `timeout` in seconds if she needs a particular value. They also have no `continueOnBlock` field, so that line comes out of her old configuration.